**Claude took the numbers straight from my Google Drive, so they must be current. Can I send the proposal deck to the client without checking?**

Check them first. When Claude builds a proposal deck, it draws figures from several documents at once, and a pricing line or a case study statistic can end up coming from an older version of a file.

Before the client sees the deck, compare the pricing slide and every quoted result with the source documents in your Drive. If a case study slide claims a 34% improvement in appointment adherence, for instance, open the original file and confirm that figure before you present it.